**When a data copy has to restart from step 1**

One finding sends an administrator back to the first step of the procedure for copying Claude Desktop on third-party (3P) data to a new device: a particular file in the application-data directory no longer matches its counterpart on the old device. That file is `ant-did`. Its contents are worth comparing across both devices whenever the user's chats, tasks, Code sessions, or projects fail to appear after the copy, and a mismatch means redoing the whole copy from step 1.